A message made of one piece of text can be written briefly or in full when calling the beta Claude Messages API at `POST /v1/messages`. The full version is an array of content blocks, each labeled with a `type`, as shown below. The brief version replaces that array with the bare string `"Hello, Claude"`, which stands for a single `"text"` block and means the same thing. Both versions are valid values for the message's `content` field.

```json
{"role": "user", "content": [{"type": "text", "text": "Hello, Claude"}]}
```